**`ANTHROPIC_GOOGLE_CLOUD_BASE_URL` and its default behavior**

`ANTHROPIC_GOOGLE_CLOUD_BASE_URL` is the environment variable for the base URL of the beta SDK client for Claude Models on Google Cloud (Anthropic managed). When no base URL is set, the client derives one from three other settings: project, location and workspace ID. The latest client version also chooses, for each request, between the workspace URL ending in `workspaces/{workspace}/invoke` and the workspace-free URL ending in `claudeOrganization/invoke`.